Suppose a scientist checks every plate and commits to checking only one in five once a particular benchmark item passes three runs in a row. That commitment has three parts: a reliability threshold for the item, a change to make and a check to keep. Checks protecting patients, or required by a regulator, always stay. AI Fluency for Scientists, a beta Claude Academy course, has learners write a benchmark decision rule of this shape.